**I want Claude to answer questions using a pile of my own documents, and someone said I need "RAG". Is that in the Bedrock course on Claude Academy?**

Yes. RAG stands for Retrieval Augmented Generation, and "Claude with Amazon Bedrock" has a part under that name. Following an introduction, it covers text chunking strategies and text embeddings. Two lessons then handle the full RAG flow: one presents it and one implements it. The later lessons add BM25 lexical search, a multi-search RAG pipeline, reranking results and contextual retrieval. So the coverage isn't limited to embeddings: lexical search and reranking each get a lesson too. A quiz on Retrieval Augmented Generation concludes the part.